**Q: Who makes the reserve-or-disclose call when a new development is logged in the litigation-legal plugin, Claude or me?**

You do. The `/matter-update` skill in Anthropic's litigation-legal plugin, which records dated events on a matter and refreshes its log row, does not decide whether a new development warrants a reserve or a disclosure. Its role is to surface the question of reclassifying the matter's `materiality` field, whose values include `reserved` and `disclosed`. The skill's own example of how the question is raised is "this might push materiality — want to reclassify?" The user supplies the answer.